At least $10,000 in credits, claimable by January 15, 2027: that was the offer Anthropic made to eligible Claude Enterprise organizations in an announcement dated October 15, 2026. The offer is subject to terms, and the credits last 30 days from the day an organization claims them before expiring. They are credits for Code Review, the pull request review feature of Claude Code, and the offer accompanied its move to general availability.